**Claude for Small Business only covers accounting and payments software, right? QuickBooks and PayPal?**

No, the list is wider than that. Anthropic's changelog names seven tools for Claude for Small Business, its package of connectors and ready-to-run workflows:

- Intuit QuickBooks
- PayPal
- HubSpot
- Canva
- Docusign
- Google Workspace
- Microsoft 365

QuickBooks and PayPal are therefore two of the seven, and both Google Workspace and Microsoft 365 appear on the list. Anthropic describes all seven as tools that small businesses already depend on, and it says that one toggle puts Claude to work in them.